**Where in admin.claude.com do I set session length and IP allowlisting for everyone at once?**

You can't set them there. Centralized management, in beta on Enterprise plans, moves company-wide settings such as SSO, directory sync, and verified domains to the parent organization console, but these two controls remain local. Session duration stays with each child organization during the beta, and each child organization keeps its own IP allowlist.

A child organization is an individual Claude organization under the parent, such as a Claude Enterprise organization, and its admins handle these organization-level security controls. A parent role doesn't add you to a child organization, so to work inside one you need to be added like any other user.